**Where Workday, BambooHR, Rippling and Gusto fit**

A team that uses Workday, BambooHR, Rippling or Gusto will find its product named among the connector options of the `human-resources` plugin in Anthropic's knowledge-work-plugins repository. These four are options only, since the plugin pre-configures no MCP server for a human resources information system. The category that groups them is HRIS, and its placeholder in plugin files is `~~HRIS`.